# Pull request description: rework logging in our Claude gateway

**What changes.** The gateway now classifies Claude API failures with SDK error codes and logs two request patterns that produce no failure at all.

**Error classification.** We used to match substrings in the response body. Since November 4, 2026, the SDK has attached the API's error code, message, and details to each API error, with one exception class per code (a constant per code in Go). This branch updates to the latest SDK version, which the feature required, and catches individual causes by class.

**Why exceptions are not enough.** Two behaviors of the models we route to would never reach those handlers.

*Switching away from Claude Fable 5.2 or Claude Mythos 5.2.* The November 9, 2026 release listed four breaking changes from Claude Fable 5.1. Three returned 400 errors and one did not. No other model read the thinking blocks of these two models, so the API removed the blocks when a conversation moved to another model, and the request went through without an error. The gateway now logs a line whenever routing makes such a switch.

*Sampling overrides on Claude Sonnet 4.6.* The November 3, 2026 notes said that Claude Sonnet 4.6, Claude Opus 4.7, and Claude Mythos 5 text carried Anthropic's text watermark on the platforms listed in "How Claude marks AI-generated content". For Claude Sonnet 4.6 there was an exception: text might not carry the watermark when a request set `temperature`, `top_p`, or `top_k` to a non-default value. The gateway now records which Claude Sonnet 4.6 requests override any of them.

**Review focus.** Please confirm that the Go worker compares against constants and no longer inspects body text.